**Loading project settings in the Claude Agent SDK**

The `setting_sources` option in the Python Claude Agent SDK, called `settingSources` in TypeScript, can point an agent at a project's own configuration. With the value `"project"`, the SDK loads CLAUDE.md, skills, and filesystem hooks from the current directory. Once these are loaded, the agent follows the project's conventions automatically while it works through its loop of tool calls.

```python
from claude_agent_sdk import ClaudeAgentOptions

options = ClaudeAgentOptions(
    setting_sources=["project"],  # Load CLAUDE.md, skills, hooks from current directory
)
```